**Q: How do I fully remove the old Claude Science app from my Mac?**

For the closed Claude Science desktop app on macOS:

1. Control-click its Dock icon and choose **Quit**. If you started it from Terminal with `claude-science serve`, also run `claude-science stop`.
2. Move **Claude Science** from **Applications** to the Trash. If it's missing there, check the **Applications** folder inside your home folder.
3. Remove the Terminal command with `rm ~/.local/bin/claude-science`.

Those steps keep your data. To remove that as well, first add your work to Claude at claude.ai/move-claude-science, then delete `~/.claude-science`. If the app opened in its own window, also delete `~/Library/Application Support/Claude Science`, which holds that window's settings and stored data. The app is no longer offered for download, so you can't reinstall it.